**Literal credentials and `http://` URLs in a Claude Code plugin's MCP entries**

If a Claude Code plugin's MCP server entry has what appears to be a credential typed directly into a header value, the author gets a warning about it. The same happens when the entry's URL uses the `http://` or `ws://` scheme and the host is not a loopback host. Neither finding is classed as an error. Both warnings come from the MCP checks that `claude plugin validate` performs, which require Claude Code v2.1.281 or later.